Claude's memory, a folder of files that Claude can open, or both together are the three ways to manage context that carries between Claude chats. No choice among them is the right answer, and a user can change their mind later. Memory takes no effort but needs occasional reading because Claude picks its contents, while a folder holds exactly what the user adds but must be kept up to date.